Two dependencies go into a Rust project before it can make async calls to the Claude API: Anthropic's client library and a runtime. The runtime is Tokio, added with `cargo add tokio --features macros,rt-multi-thread`, which enables the `macros` and `rt-multi-thread` features. The client library is the Anthropic Rust SDK, which is in beta and is added under the crate name `anthropic` by running `cargo add anthropic`.